The string `"github"` appears twice when you define a GitHub-enabled review agent in Claude Managed Agents (beta). It first names the MCP server being declared, and it then lets the tools list refer to that server. In this Python example for `claude-opus-5-6`, which also switches off web search and web fetch, the two places are `name` inside `mcp_servers` and `mcp_server_name` inside the `mcp_toolset` entry:

```python
agent = client.beta.agents.create(
    name="Code Reviewer",
    model="claude-opus-5-6",
    system="You are a code review assistant with access to GitHub.",
    mcp_servers=[
        {
            "type": "url",
            "name": "github",
            "url": "https://api.githubcopilot.com/mcp/",
        },
    ],
    tools=[
        {
            "type": "agent_toolset_20260401",
            "configs": [
                {"name": "web_search", "enabled": False},
                {"name": "web_fetch", "enabled": False},
            ],
        },
        {
            "type": "mcp_toolset",
            "mcp_server_name": "github",
        },
    ],
)
```